An optional tool parameter carrying `x-mcp-header`, the schema annotation that mirrors an argument into an `Mcp-Param-` HTTP header, still needs its header whenever it is supplied. Under MCP's SEP-2243 for the Streamable HTTP transport (created 2026-02-04), the client MUST include the header when the optional parameter is provided. For a parameter annotated `"x-mcp-header": "Region"` and called with `"region": "us-west1"`, the request carries:

```http
Mcp-Param-Region: us-west1
```

The header is omitted when the parameter is null or missing.